On her first day owning an astronomy-club Q&A bot, a developer tries to pull up the organization's safety matters. One attempt is rejected as unauthorized. She changes a setting, and the next attempt is forbidden. She starts searching for a separate fix for each status code.

For listing Safety Cases through the Safety Cases API, the three codes share one response. Whether the list request returns 401, 403, or 404, compare your setup with each step of the API's "Get access" instructions. She should go through all of the steps in turn, including any that a previous owner may have marked as done.

Other failures lead elsewhere. If every request returns 400, confirm that the Compliance API is on and that the `anthropic-version` header is sent. A 429 or 503 should be retried later.